**Dashboards in Major**

Major, a Claude-powered platform for building internal apps, creates dashboards from descriptions. Its Claude Marketplace listing says that a user describes a dashboard and Major builds it. The dashboard pulls live data from the company's databases and its SaaS (software as a service) tools, and combines that data in one view that can be shared. The listing presents the capability under the heading "See your business in one place".